A security team that watches company computers through an endpoint detection and response (EDR) console has a blind spot when Claude Cowork runs locally: shell commands and code execute in an isolated virtual machine, out of view of the computer's existing sensor. The gap exists for standalone Cowork and for the unified Claude experience that combines chat with Cowork. To get that activity into the same console, IT and security admins place the sensor in the virtual machine itself, using the EDR sensor integration for Claude Cowork on Claude Desktop (beta, Team and Enterprise plans).